**`anthropic.custom_tool_use <name>` and `anthropic.tool_use <name>`**

`anthropic.custom_tool_use <name>` is an INTERNAL OpenTelemetry span from the Claude SDK. It marks a tool that the tool-runner helper executed in your process, and it sits directly under `anthropic.messages.tool_runner`. `anthropic.tool_use <name>` comes from the Claude API instead: it marks a server-side tool and sits under the request's SERVER span. API spans reach you through a Console telemetry destination, a registered OTLP endpoint, on the Claude API only. Both span families are in beta.

```
anthropic.messages.tool_runner INTERNAL (SDK)
├── anthropic.messages.create CLIENT (SDK)
│   └── anthropic.messages.create SERVER (API)
│       └── anthropic.tool_use web_search INTERNAL
└── anthropic.custom_tool_use get_weather INTERNAL (SDK)
```